**Q: I turned on extended thinking with Claude Sonnet 4 and the thinking text reads like a recap. There's also a `signature` field I can't read. Is my response broken?**

Nothing is broken, since this is the default for Claude 4 models. Claude Opus 4 and Claude Sonnet 4 launched on May 22, 2025 with extended thinking, the capability in which the model thinks step by step. By default, extended thinking in these models returns a summary of Claude's full thinking process. The readable text you see is that summary.

The full thinking still comes back in the response, but in encrypted form. It sits in the `signature` field of the `thinking` block, which is why that field isn't readable text.